Dana runs a bedding shop and noticed something odd after the twin mattress sold out: the shop window price went up, but her back-office catalog showed the same number as before. She wondered whether one was wrong.

In Anthropic's commerce-agents repository, both are right. A family is a product with options, such as a mattress by size, and each purchasable size is a variant. The storefront price is the lowest in-stock variant's price, a "from" price, and the family counts as in stock while any variant is. The merchant portal instead uses the lowest variant's price whether it is in stock or not, so the catalog does not show a move when a size sells out. Portal stock is the sum of the variants, and the portal reads the per-variant range from the pricing context.